**Decision guide: judgment calls while iterating with skill-creator**

The skill-creator skill in Anthropic's claude-plugins-official repository has Claude improve a skill over repeated rounds of testing and user review. Four questions come up in those rounds.

**Which test cases deserve attention?** The user's comments arrive in `feedback.json`, one entry for each run. Where the `feedback` field is an empty string, the user considered the output fine. Where it holds a specific complaint, that test case is the place to focus improvements.

**What should the baseline be?** A baseline is the set of runs that the current skill is compared against, and it is rerun in each iteration.
- For a new skill, the baseline is always `without_skill`, meaning no skill at all, and it does not change between iterations.
- For an existing skill, Claude uses its judgment. The candidates are the original version the user came in with and the previous iteration.

**Is another round needed?** Iteration continues until one of these holds:
- The user says they're happy.
- All of the feedback is empty, meaning everything looks good.
- Meaningful progress is no longer being made.

**Is a more rigorous comparison called for?** A user may ask something like "is the new version actually better?" For such cases skill-creator offers blind comparison, with details in `agents/comparator.md` and `agents/analyzer.md`. An independent agent receives two outputs without being told which is which and judges their quality, and an analysis of why the winner won follows. The method is optional and requires subagents. According to skill-creator, most users won't need it, and the human review loop is usually sufficient.